**Are there existing MCP conformance scenarios tied to a specific SEP that I could study before writing mine?**

Yes. SEP-2484 (created 2026-03-27) pointed to four scenarios in the Model Context Protocol conformance repository that already showed the pattern it formalized, which is tagging a scenario with the SEP it covers:

- `JsonSchema2020_12Scenario` for SEP-1613, in `src/scenarios/server/json-schema-2020-12.ts`
- `ElicitationDefaultsScenario` for SEP-1034, in `src/scenarios/server/elicitation-defaults.ts`
- `ServerSSEPollingScenario` for SEP-1699, in `src/scenarios/server/sse-polling.ts`
- `ElicitationEnumsScenario` for SEP-1330, in `src/scenarios/server/elicitation-enums.ts`

All four live in the `modelcontextprotocol/conformance` repository on GitHub and are written in TypeScript, the language used for authoring scenarios. SEP-2484 cited them in its reference implementation as evidence that scenario tagging was already in use.